A staff scientist in a cancer lab sees that some cells in her single-cell chromatin data show very few open regions while others show an enormous number, and some regions are open in only a handful of cells. She wants starting cutoffs.

The quality-control step of the PeakVI reference, part of the scvi-tools skill in Anthropic's Bio-Research plugin, supplies three. PeakVI is a deep generative model for single-cell ATAC-seq data. Cells are kept when they have more than 500 peaks. Cells with 50,000 or more peaks are removed as potential doublets. Peaks are kept when accessible in at least 10 cells.

```python
adata = adata[adata.obs['n_peaks'] > 500].copy()
adata = adata[adata.obs['n_peaks'] < 50000].copy()  # Remove potential doublets

sc.pp.filter_genes(adata, min_cells=10)
```

The `n_peaks` column holds peaks per cell, copied earlier from scanpy's `n_genes_by_counts`. Despite its name, `sc.pp.filter_genes` filters peaks in this matrix.